**Briefing: how the Claude Code team is structured**

*As described by Fiona Fung, Director of Engineering for Claude Code and Claude Cowork, at Code w/ Claude SF 2026.*

**Mandated rules.** Three core team principles were non-negotiable "must dos." The first was to dogfood the product relentlessly, meaning that every member, including cross-functional partners, used Claude Code and Claude Cowork. The second was to keep the team as flat as possible. The third was not to hesitate to kill processes that no longer work, and team members were explicitly permitted to question and end old ones.

**Managers.** When Fung joined Claude Code, she wanted every manager to begin as an individual contributor (IC). The aim was for managers to learn how to be effective engineers on the team by shipping, and to live through what being an engineer at Anthropic is like. One overall mission covered both Claude Code and Claude Cowork. Managers supported pods of work and kept the team agile so that people could move to where the work was.

**Pods.** These small sub-teams worked out whatever was not mandated as a team principle. Within the few core rules, a pod could adapt its use of Claude for triage, its planning rituals or standups, and the order in which workflows got "Claudified."

**Engineering profiles.** Fung weighted two profiles heavily. One was the creative builder with product sense, whom she described as deeply curious and passionate about shipping products that solve problems. The other was the engineer with deep systems expertise, a background she found missing when she arrived and one the team needed while building Claude Code on the Web so that Claude could run everywhere. Raw throughput counted for less with her because, she said, "the models handle that."